# Lab notebook: signing in to Claude Platform on two machines

**Machine 1: Linux workstation, Go toolchain present.** I wanted `ant`, the CLI for Claude Platform, built from source. That route requires Go 1.26.11 or later, and my version qualified.

```bash
go install github.com/anthropics/anthropic-cli/v2/cmd/ant@latest
export PATH="$PATH:$(go env GOPATH)/bin"
ant auth login
```

The second line was necessary here. Go places the binary in `$(go env GOPATH)/bin`, and that directory was missing from my `PATH`. Anyone who already has it there can skip the line.

The third line opened my browser. Because this was my first sign-in and I belong to two organizations, I chose an organization and then a workspace. A colleague with a single organization only had the workspace to choose.

**Machine 2: Windows laptop.** The CLI can be installed inside Windows Subsystem for Linux (WSL) with the curl command, so I ran everything in a WSL shell:

```bash
curl -fsSL https://platform.claude.com/install/ant.sh | sh
ant auth login
```

Rule for this machine: since the sign-in happened in WSL, my code has to run in WSL too, so that it finds the sign-in. I moved my test script there instead of launching it from the Windows side.

**Observation for both.** I passed no credentials in code. After `ant auth login`, the Claude SDK and the CLI use the signed-in credentials on their own. The exception is an environment where `ANTHROPIC_API_KEY` is set, so I checked that neither shell had that variable before testing.